**Is there anything for Claude that works with Toggl Track? I forget to log my hours constantly and would love to handle it in the chat.**

Yes. Toggl Time Tracker is a plugin listed in the Claude marketplace, and it connects that kind of request to Toggl Track. Its listing summarizes the job as "Track time and pull reports from Toggl Track — start/stop timers, log hours, weekly summaries." So it covers both halves of time tracking: recording time, by starting and stopping timers or logging hours, and reading it back, through reports and weekly summaries drawn from Toggl Track. The plugin's page on claude.com has an "Add to Claude" button for installing it.